# Review: a Slack workflow that expects Claude Tag to reply

A teammate proposed a Slack workflow that posts this top-level message in a channel with Claude Tag (Claude in Slack) whenever a deploy fails:

```text
Deploy failed. Please take a look.
```

**Comment 1: nothing here triggers Claude.** Claude treats workflow posts like those of any other app, integration or bot. It reads them as context and replies only if the message includes `@Claude`. Revised text:

```text
Deploy failed. @Claude triage this
```

Claude replies in a thread under the workflow's message.

**Comment 2: two conditions silence the bot's mention.** It gets no reply if the channel's **Respond automatically** setting is off, or if the channel is a Slack Connect channel shared with another company. A person's mention gets through in either case.

**Comment 3: check the setting before shipping.** Open **Configure** in the footer of any Claude reply in the channel to find the **Respond automatically** toggle, and click **Save** after switching it. You can also ask Claude in the channel to change it. Owners and Claude Tag admins can use **Organization settings > Claude Tag**, pick the channel on the **Channels** tab, and switch it on the **General** tab. All three change one setting.

**Comment 4: alternatives.** The original text still works as context. When a person asks about the failure, Claude can answer from the post, and a person who mentions Claude in the channel or in the post's thread can have it act. For a scheduled check that posts what needs attention, set up a routine.